**What is Motherboard? I saw it listed for Claude and had never heard of it.**

Motherboard is a service knowledge platform for field service teams, specifically teams that maintain complex equipment and robotic fleets. It appears in Claude's marketplace on claude.com as a connector, which is an integration that lets Claude reach information held in another system. Once the connector is added, Claude can read a company's service tickets, equipment records, SOPs (standard operating procedures) and service manuals from Motherboard, using the permissions that the person already has there. It is meant for companies that already run Motherboard, since using it requires a Motherboard account provided by your company.